Two AWS-related platforms offer Claude Sonnet 5.6, and each spells the model ID its own way. The short, unprefixed form, `claude-sonnet-5-6`, belongs to Claude Platform on AWS. The longer form opens with a prefix that gives AWS permission to route requests across the world, and it is meant for the `InvokeModel` and `Converse` APIs on Amazon Bedrock's `bedrock-runtime` endpoint. Written in full, that Bedrock ID is `global.anthropic.claude-sonnet-5-6`.